The credential for the Claude Tag Datadog connector consists of two keys created in Datadog: an API key and an Application key. Create the API key under a service account, then create the Application key under that same service account. The Application key is the one that carries the read scopes, so restrict it to read-only roles. Datadog's own guide for creating the credential is at docs.datadoghq.com/account_management/api-app-keys/.